**Q: My Mac has a recent enough PowerPoint, so I figured Claude would work in it. But I'm on a macOS release older than 13.3. Does the operating system matter?**

It does. A supported PowerPoint version (16.46 or later on Mac) is only half of the requirement, because Claude for PowerPoint on Mac also needs macOS 13.3 or later. With an earlier version of macOS, switch to PowerPoint on the web, opened in a current browser, which is also a supported place to run Claude for PowerPoint. The add-in is available there on the same plans: Pro, Max, Team, and Enterprise.